**Q: I'm estimating spend for a long Claude Fable 5.1 agent run. Do I multiply the per-turn reminder's tokens by every copy sitting in the history?**

Not if the reminder goes out as a turn-scoped system message, a `role: "system"` entry with `clear_at: "next_user_message"` (beta, header `mid-conversation-system-clear-at-2026-08-21`). As soon as a later user message exists, the Claude API clears the older copies. They still occupy slots in the `messages` array, but Claude Fable 5.1 can't see them and they cost no input tokens. On any given request, the model reads the newest copy alone, so that is the one to count. Pruning old copies would save nothing, and it does harm: removing or rewriting them edits earlier turns and invalidates the thinking blocks after them.